**Template: a rubric proposal for a Claude email drafter**

Before a judge model grades anything, the author of an eval sends the app owner a proposed rubric, the list of criteria each output is scored against. This filled-in example concerns a hypothetical app that uses Claude to draft replies to developers' questions about a company's API.

*Included*

| Criterion | Note |
|---|---|
| Cites credible sources | You said drafts shouldn't cite Wikipedia. I wrote the principle behind that complaint instead of hard-coding one domain. |
| Names response fields correctly | This relies on the claim "the API returns field X". I will confirm it against the docs or code before it goes into the grader. |
| Length, reported as a continuous measure | You want shorter replies, but not at the cost of completeness. |

*Considered and left out*

| Criterion | Why |
|---|---|
| Uses trustworthy references | It scores the same quality as "cites credible sources" and would count it twice. |
| Fails above a fixed length | A pass/fail cutoff hides the tradeoff. |

**Why the template has this shape.** The second table exists so that the owner can pull a dropped criterion back in, rather than wonder whether the author ever thought of it; one line of reasoning per entry is enough. The verification note is there because rubrics are generated text and hallucinate as readily as any other. Length stays continuous because the owner described a tradeoff between brevity and completeness. A threshold can always be laid over a continuous number later, whereas a binary grade throws away the shape of that tradeoff.